**Planning long, quiet agent tasks: will the SDK loop survive?**

*Our agent will run jobs that may produce nothing for a quarter of an hour. I'm reading events with a plain Python loop and assumed it would simply wait.*

Don't count on it. A self-hosted Claude Managed Agents server can close a session's event stream after 10 minutes with no events, even while the agent is still working. A silent stretch of 15 minutes is past that point.

A basic `for event in stream` loop over `client.beta.sessions.events.stream(session_id)` doesn't reconnect, so you need to add that handling. Since a stream delivers only the events that come after it opens, your reconnection logic has to account for events sent during the gap. To see whether the agent is still busy, check the session's status in the server's console or with `ant beta:sessions connect`.